**Questions and answers on the iubenda plugin for Claude**

*Is a paid iubenda plan required?*
No. The marketplace listing for "iubenda: Privacy policy & cookie banner" states that the plugin works with all iubenda plans, the free one among them.

*Which tools create things, and can those things be deleted?*
Five tools create and five delete, in matching pairs:

- `create_site` and `delete_site`
- `create_privacy_cookie_policy` and `delete_privacy_cookie_policy`
- `create_terms_conditions` and `delete_terms_conditions`
- `create_cookie_solution` and `delete_cookie_solution`
- `create_site_pcp_service` and `delete_site_pcp_service`

*Will Claude delete a site without checking first?*
The listing says it will not. In its words, "Claude asks before anything final or permanent, like finalizing a policy or deleting a site." Deleting a site is one of the two examples in that statement, and finalizing a policy is the other.

*Which tools retrieve information?*
The retrieval tools are those whose names begin with `get_`. Each of the five pairs above has one: `get_site`, `get_privacy_cookie_policy`, `get_terms_conditions`, `get_cookie_solution` and `get_site_pcp_service`. Three more stand outside those pairs, namely `get_user`, `get_pricing_package` and `get_pcp_service`. A further one, `get_scan`, is one of the plugin's scan tools.

*Do the create, get and delete tools follow a naming pattern?*
For those five pairs they do. The same ending follows each verb, as in `create_cookie_solution`, `get_cookie_solution` and `delete_cookie_solution`.